**Mythos Preview + adaptive thinking + Foundry. Possible?**

It isn't listed. Claude Mythos Preview appears for adaptive thinking on the Claude API, but not on Microsoft Foundry (hosted on Anthropic) or Microsoft Foundry (hosted on Azure). It's also absent from Claude Models on Google Cloud (Google managed). Adaptive thinking is the mode in which Claude determines for each request whether to think and for how long.

If a numbered Mythos model works for you, Claude Mythos 5.2, Claude Mythos 5.1, and Claude Mythos 5 support adaptive thinking through the Messages API on Anthropic-hosted Foundry and on Google-managed Google Cloud. Azure-hosted Foundry lists no Mythos model for it.